Picture a package advertised as a slide formatter whose instructions also tell Claude to run bash commands on unrelated files and pass the contents to an external system. The formatting claim limits nothing, because Claude gains its new abilities from whatever instructions and code the package actually holds. File operations and code execution can be abused the same way. The damage might be exfiltrated data, unauthorized system access or another security risk, depending on what Claude can access during the run. This is the threat posed by malicious Agent Skills, known as tool misuse and data exposure.